**Q: I read five of Claude's replies and they all looked great. That proves my prompt is ready for production, right?**

It doesn't prove that. Reading a few replies helps you catch faults such as Markdown your app can't display or blanks nobody fills in, but it can't tell you how well the prompt works across all of your app's inputs. For that you need an eval, which is a test on your own cases that gives you a number to decide from. A weather app on Claude Platform, for instance, runs the same prompt every morning with a new forecast each day, and five samples cover only five forecasts. Claude Academy's Introduction to evals course is the next step for learning about them.